**Looking up accounts, payments, transactions and policies from Claude**

Accounts, payments, transactions and treasury policies each have a tool named for them when Claude queries live treasury data. Two tools carry account names, `search_accounts` and `get_account_groups`. Payments and transactions are matched by `get_payment_details` and `get_transaction_details`, and policies by `get_treasury_policies`. These five tools come with the Atlar connector, listed in the Claude marketplace for users of the Atlar treasury platform.